EFS, short for Enterprise Frontier Safeguards, sits outside both HIPAA eligibility and the Business Associate Agreement (BAA) that a company may hold with Anthropic. For Claude Platform workspaces that use EFS, the resulting rule is a full ban on protected health information (PHI). The ban applies regardless of whose data it is: a company that offers EFS to its customers also can't pass along PHI on those customers' behalf through an EFS workspace.